When a loan officer has Claude reassign a loan or update a borrower in an nCino mortgage pipeline, two controls are said to apply: the user's existing permissions govern the action, and the audit trail records it. This claim covers every action and comes from the Claude marketplace listing for nCino Mortgage LO MCP, which reads: "Every action runs against your existing permissions and is written to the audit trail."